"Where did this figure come from, and will we get it the same way next month?" A controller at a manufacturing firm asks this whenever a report reaches her desk, and she asks it twice when AI helped produce the report.

Prophecy addresses both halves of the question in its description of Prophecy DataGPT, a plugin for Claude. On the first half, Prophecy says any number can be checked, because every answer comes with the workflow and the code behind it. On the second, it says approved workflows can be rerun on new data the same way every time, or scheduled.

In practice, the controller would examine the workflow and code that accompany a figure. Once that workflow is approved, her team could run it again when next month's data arrives or put it on a schedule.